**Q: I have an Admin API key, so I assumed I could use it to add a service account to a workspace. Is that right?**

No. The Claude API's Create Service Account Workspace Member endpoint, `POST /v1/organizations/workspaces/{workspace_id}/service_accounts`, does not accept Admin API keys. It requires an OAuth access token that carries the `org:admin` scope.

There are two ways to get such a token. One is to log in with the `ant` command and request the scope:

```bash
ant auth login --scope org:admin
```

The other is to obtain the token through a workload identity federation rule. Whichever route you take, send the resulting access token in the `Authorization: Bearer` header of the request in place of your Admin API key.